**I thought 128K output tokens was a hard ceiling. Is there really no way to get a longer response from Claude Sonnet 5.5?**

The 128K limit applies to the synchronous Messages API. On the Message Batches API, a beta raises the maximum to 300k output tokens when you send this beta header:

```
output-300k-2026-03-24
```

Nine models support it. In the Sonnet family they are Claude Sonnet 5.5, Claude Sonnet 5 and Claude Sonnet 4.6. The Opus models are Claude Opus 5.5, Claude Opus 5, Claude Opus 4.8, Claude Opus 4.7 and Claude Opus 4.6. Claude Haiku 5.5 completes the list.

You need both parts, a batch request and the header. Claude Sonnet 5.6 is not named among the supported models, which matters if you rely on 300k output and plan to migrate.